**Blocking a project's MCP server where no approval prompt appears**

Some Claude Code sessions, such as `claude -p` runs and Agent SDK sessions, load Model Context Protocol (MCP) servers from a project's `.mcp.json` without asking first. You can still keep one out. To leave project settings out as a whole, use `--setting-sources` on the command line or `settingSources` in the Agent SDK. To block a particular server whatever the permission mode, add it to `disabledMcpjsonServers`.